An on-call guide is taking shape at a ferry operator, and its author needs a checklist for the night when every Claude call to the timetable tool dies on a secure connection error.

The tool is a Model Context Protocol (MCP) server behind an MCP tunnel in Claude Enterprise. When the tunnel's proxy logs `tls handshake failed` for each request, Anthropic rejects the proxy's certificate. The checklist has four causes, and each one gets checked:

1. The certificate authority (CA) isn't active on the tunnel.
2. The route name, which appears in the connector URL, has an underscore.
3. The server certificate has expired.
4. A server certificate that the operator supplied misses a requirement.

The guide also notes that a single line during a reconnect is expected, and that a research preview tunnel must be on release 3.0.0 or later for the checklist to apply.